# Decision guide: what to ask Claude Cowork for when your books and bank disagree

Claude Cowork, a workspace in Claude, fits the job when you have bank exports and ledger files that should agree. It matches transactions across those sources, flags what does not line up, and delivers an annotated reconciliation report. What you request depends on your situation.

**You need to know what is wrong and how to fix it.** Ask for the reconciliation with correcting journal entries, the bookkeeping entries that resolve each discrepancy. The response explains the reconciliation logic and names the specific problems, for instance a payment made twice, interest income that is missing, or a bank fee that was never recorded. The entries arrive correctly formatted and balanced, carry the IDs from your chart of accounts (your list of accounts), and are ready for your review.

**You need a record for your files or an auditor.** After the reconciliation, continue the conversation and request a formal reconciliation summary document for the month.

**The same errors seem to return.** Ask Claude which expense categories needed the most adjustments and whether there are patterns in how you record transactions. The purpose is to find recurring issues and correct their root cause.

**You are several months behind.** Claude can coordinate parallel workstreams in Cowork, so the months do not have to be handled strictly one after another. January can be under analysis while February is also in progress.